To save typing, an engineer on a greenhouse climate-log agent wrote one shell loop that builds every image with a `-f` flag and `.` as the context. The loop matches only two of the three build commands.

Self-hosted Claude Managed Agents on Kubernetes needs a server, a dispatcher and a sandbox image. The server and dispatcher builds each name a Dockerfile and use the release archive's top directory as context. The sandbox build has no `-f` and uses `kubernetes/sandbox` as context:

```bash
docker buildx build --platform "$PLATFORM" -f kubernetes/server/Dockerfile -t "$REGISTRY/cma-server-image:$TAG" --push .
docker buildx build --platform "$PLATFORM" -f kubernetes/dispatcher/Dockerfile -t "$REGISTRY/cma-dispatcher:$TAG" --push .
docker buildx build --platform "$PLATFORM" -t "$REGISTRY/cma-sandbox:$TAG" --push kubernetes/sandbox
```

`PLATFORM` is the architecture of the cluster's nodes, such as `linux/amd64`, whatever the engineer's own machine is. `REGISTRY` is a registry the cluster can pull from, and `TAG` is the release version.